To save money, a startup founder moves a complicated analysis job to the cheapest Claude model on offer, while leaving simple paperwork handling on the most capable one out of habit. She wonders whether either choice is right.

Anthropic's August 2026 guide to cost visibility and control in Claude warns against both. Assigning complex reasoning to a less expensive model often makes the finished task more expensive, the guide says, because the model burns tokens on retries and needs more human correction. The mismatch in the other direction also wastes money: putting a frontier model on basic document processing pays for capabilities the task never uses.

Following the guide, the founder would swap the assignments, giving the hard reasoning to the more capable model and the routine documents to the less expensive one.